**Briefing: the webinar "Claude in Microsoft Foundry: Tool Integrations in Practice"**

*Subject.* This on-demand webinar starts from the premise that a single well-crafted prompt only gets an agent so far. Its topic is how to take agents further using the tool integrations available for Claude in Microsoft Foundry hosted on Azure. Workflows are built from scratch during the session, with attention to the setup choices that matter most and how to get them right from the start.

*Format.* The rebroadcast was a pre-recorded showing of a session held on 3 September. Although the presentation itself was recorded in advance, Anthropic team members were in the chat live to answer questions.

*Speakers.* Two speakers are featured: Amanda Wong of Applied AI at Anthropic, and Haoran Cheng, a Product Manager at Microsoft.

*Tools covered.* Five integrations for Claude in Microsoft Foundry hosted on Azure are explained:

1. Tool search
2. The MCP connector
3. Web search
4. Web fetch
5. Structured outputs

*What viewers learn about them.* The webinar explains how each of these five tools works on Claude in Microsoft Foundry and how a viewer can confirm that their own setup is correct. It also goes through the setup checks that get all five tools running correctly the first time.